**Q: New breakout in agent-sdk-workshop: where does the configuration go, and what do I set?**

It goes in the breakout's `config.py`. In anthropics/agent-sdk-workshop, the hands-on materials for the Python Claude Agent SDK, a breakout is an exercise where attendees compose an agent from pre-built tool and sub-agent libraries. After copying `extend/_template/` to `02-breakouts/your-name/` and writing the mock data JSON, you fill in starting values for three settings: `TOOL_CATEGORIES`, `SUBAGENTS` and `SYSTEM_PROMPT`.

These are starting values because attendees make their own choices during the session, picking from lists and writing prompts without writing code. The shared function `_build_options()` in `02-breakouts/_shared/agent_base.py` takes any config module, validates it and translates the categories into tool names.